**Generating the random values for an approval**

Each Linked billing approval (beta, Claude Platform OAuth) starts with two random strings, which Python's `secrets.token_urlsafe` can produce: an argument of 32 for `state` and 64 for the PKCE code verifier. The verifier stays stored on your back end at this step, while a value derived from its SHA-256 digest goes into the pushed authorization request to `auth.claude.com`. That unpadded, URL-safe Base64 value is the `code_challenge`, and its `code_challenge_method` is `S256`.

```python
import base64
import hashlib
import secrets

state = secrets.token_urlsafe(32)
code_verifier = secrets.token_urlsafe(64)
digest = hashlib.sha256(code_verifier.encode()).digest()
code_challenge = base64.urlsafe_b64encode(digest).rstrip(b"=").decode()
```